**Where repeatable verdicts come from**

Given the same rules and the same field values, a moderation decision should never vary, and every assertion checked along the way should leave a record. The Claude Cookbook's "Content policy enforcement with Claude" pipeline gets both properties by keeping models out of the final step. Claude compiles policy into rules and extracts typed fields from content earlier on; the component that matches one against the other, without any model call, is the rule engine.